**I'm new to design and not sure how font pairing works. If I use the Midnight Galaxy look from Anthropic's theme-factory skill, which typefaces go on the titles and which go on the regular paragraphs?**

Headers in the Midnight Galaxy theme are set in FreeSans Bold, and body text is set in FreeSans. Both come from the same font family, so titles differ from paragraphs by their bold weight. The theme belongs to the theme-factory skill in Anthropic's anthropics/skills repository, and its file, `skills/theme-factory/themes/midnight-galaxy.md`, states the pairing under a Typography heading:

```markdown
## Typography

- **Headers**: FreeSans Bold
- **Body Text**: FreeSans
```

No other typefaces are named for this theme.